Easy questions work fine in a university's course-advising bot, but hard ones about conflicting prerequisites now end in a client timeout. The bot reaches Claude through LiteLLM and gives up if no text appears within a short window, a rule written before the move to Claude Sonnet 5.6.

The silent stretch is thinking time. Thinking can't be disabled on Claude Sonnet 5.6, and each thinking summary, the summarized account of its reasoning, arrives only after the reasoning ends. A client watching for text can therefore wait with nothing to show while the model is working.

Applications that call Claude Sonnet 5.6 through LiteLLM, or through any other client that waits for text, need to avoid timeouts during that period. The developer should review the bot's wait-for-text rule against its hardest questions. To keep students informed meanwhile, it can show progress another way or use thinking titles, which are in beta.